The MCP Inspector is a browser-based debugging tool built into the Python MCP SDK, the Python library for building MCP (Model Context Protocol) servers. It lets a developer test and debug an MCP server in real time. The server does not have to be connected to a full application first, because the developer exercises it directly from the inspector's page in the browser.